Task Manager for GoHighLevel, a plugin in the Claude marketplace, reaches further than its name suggests. According to its marketplace listing, users get all MakeBox tools for GoHighLevel, not only the ones for tasks. The listing puts the total at more than 700 actions and names contacts, conversations, calendars, deals, workflows, invoices, emails and social posts among the areas covered, with more beyond those.